**How to get a cited answer from a plain text document (Python, Messages API)**

This procedure turns on the Claude API's citations feature, which returns the passages that back Claude's claims.

1. Add a block of type `document` to the content list of the user message. For plain text, its `source` has type `text`, media type `text/plain` and the text itself in `data`.
2. Set `"citations": {"enabled": True}` on that block.
3. Put the question in a `text` block in the same content list.

```python
client = anthropic.Anthropic()

response = client.messages.create(
    model="claude-opus-5-6",
    max_tokens=1024,
    messages=[
        {
            "role": "user",
            "content": [
                {
                    "type": "document",
                    "source": {
                        "type": "text",
                        "media_type": "text/plain",
                        "data": "The grass is green. The sky is blue.",
                    },
                    "title": "My Document",
                    "context": "This is a trustworthy document.",
                    "citations": {"enabled": True},
                },
                {"type": "text", "text": "What color is the grass and sky?"},
            ],
        }
    ],
)
print(response)
```

When you add further documents, repeat step 2 for every one of them. The setting is made per document, and one request cannot combine citation-enabled documents with documents that lack it.

Write the code that reads the response so that it handles several text blocks, because a cited answer might be split into more than one. Any of those blocks can hold a claim together with a list of the citations supporting it. Since this example uses plain text, its citations give a character index range counted from 0. PDFs would instead give a page number range counted from 1, and custom content documents a content block index range counted from 0.